The `/standup` skill of Anthropic's Engineering plugin, published in the knowledge-work-plugins GitHub repository, closes with three tips for users. "Run it every morning" is about building a habit and never scrambling for standup notes. "Add context" suggests adding any nuance about blockers or priorities after the update has been generated. "Share format" invites the user to ask for the update formatted for Slack, email or the team's standup tool.